**Q: I'm loading the Zoom Video SDK for Web from the CDN instead of npm. I can still reference it as ZoomVideo, can't I?**

No. The CDN build of the Zoom Video SDK for Web exports as `WebVideoSDK.default`, not `ZoomVideo`, so code that loads it from the CDN should use `WebVideoSDK.default`.

A second thing to watch for is network blocking. Some networks or ad blockers may block `source.zoom.us`. The Zoom plugin's video-sdk/web skill, in Anthropic's knowledge-work-plugins repository, advises either allowlisting that domain or using a permitted fallback strategy. It lists both points under "CDN vs NPM" and refers readers to `examples/session-join-pattern.md`.